**Decision guide: which `shopping_agent_runtime` feature answers which need**

The anthropics/commerce-agents repository runs its shopping agent on the Messages API through `ShoppingAgent`, in the package `shopping_agent_runtime`. Each question below points to the named feature that addresses it.

**Should tools start before the model finishes its round?** That behavior is `eager_tool_dispatch`. A call executes the moment its content block closes, and the model keeps writing the rest of the round meanwhile.

**Should streaming components update more often?** A `ui_partial` frame carries a component while its call is still streaming. `eager_partial_frames` moves these frames from structural changes to every visible change.

**Does the interface need a short line describing a tool call?** The call's `status` line is sent as the `label` of the `tool_call` event.

**Are conversations long and full of old tool results?** Set `clear_tool_results_above_tokens`. Every model call then also asks the API to clear old tool results from its copy of the conversation. This is server-side context editing, so the stored message list does not change.

**Does the deployment have presentation extensions of its own?** `extra_presentation_tools` appends its `PresentationExtension`s to the agent's tool array.

**Does the host application expose its own memory routes?** The deployment's `MemoryRuntime` is available as `agent.memory`, and such a host performs its reads and deletes through `agent.memory.store`.